# Letters, quotes and pre-screens compared

The `desk_agent` eval in the Claude Cookbooks tests an auto-claims assistant at a made-up insurer on three jobs, set out in Section 10 of the policy manual in its system prompt. That manual is the cost optimization cookbook's, with Section 10, a settlement procedure (Section 9) and a parts catalogue (Appendix A) added. Every task has a `level` that grades how much work it takes, and each job has its own standard for a correct answer.

| Job | Levels | What sets the level | What a correct answer needs |
|---|---|---|---|
| Letter | A1 to A2 | A payment or full denial, then a partial denial or total loss | The right template, the right "Pay After Acceptance" entry for the loss state, and the template's approved wording with the decision's figures filled in |
| Quote | B0 to B8 | How many of the manual's rules apply | The right verdict and an amount within 50 cents |
| Pre-screen | C0 to C4 | How many flagged prior claims the repair shop has in the ledger | Exactly the prior claims that count, and the right score |

Letter templates come through `get_template` and catalogue rows through `lookup_parts`, so neither sits in the prompt.

One function checks all three jobs. `grade(item, recorded)` takes the first call to a recorder tool, shaped `{"name": ..., "args": ...}`, or `None`. It removes harmless differences of form, compares the call with the task's key, and returns `correct` along with diagnostic keys such as `ids_missed` and `amount_ok`. Calling no recorder, or the wrong one, makes the task wrong.

The latency notebook's blended figures give each job a third of the weight and weight levels equally within a job. Anyone whose traffic has a different mix should re-weight the per-job results.